Status 401, typed `authentication_error`, is how the Claude API rejects an API key that it cannot accept. Three conditions of the key itself lead to it: the key has an invalid format, the key was revoked, or the key was deleted. The error is not retryable, so resending the request with the same key does not help. The caller needs to supply a valid credential first.